`allowed_tools` is a field that SEP-1577 (Sampling With Tools, created 2025-09-30) sketched for Model Context Protocol (MCP) sampling as a possible follow-up, not as part of the SEP. Its purpose was to enable or disable tools without breaking context caching. The SEP suggested it might be merged under the tool choice field of a `sampling/createMessage` request, similar to what OpenAI did, and gave this TypeScript shape:

```typescript
interface ToolChoice {
  mode?: "auto" | "required";
  allowed_tools?: string[]
}
```